A Model Context Protocol (MCP) server on the stdio transport that needs to interact with the client cannot do so by sending its own JSON-RPC request: specification version 2026-07-28 forbids requests on the server's `stdout` with a MUST NOT. Such server-to-client exchanges follow the Multi Round-Trip Requests pattern instead, in which the server carries the interaction in a reply called `InputRequiredResult`.